**Q: No human typed my calendar function's output, so labeling it a user message feels wrong. Shouldn't it go on the assistant side, since Claude asked for it?**

In the Claude Messages API the `tool_result` block, which carries a tool's output, belongs in a message with the `user` role. The assistant side holds something else: Claude's previous response, the one containing the `tool_use` block that requested the call. Place that response before the result so that Claude has the full history.

In Python, these two entries follow the original user message, with `response` as the earlier reply, `tool_use` as its tool call block and `result` as your output:

```python
{"role": "assistant", "content": response.content},
{"role": "user", "content": [
    {"type": "tool_result", "tool_use_id": tool_use.id, "content": json.dumps(result)}
]},
```